To pair streamed search results with the query that produced them in a Claude Messages API response, compare IDs. Results arrive, after a pause for the search, in an event like this:

```sse
event: content_block_start
data: {"type": "content_block_start", "index": 2, "content_block": {"type": "web_search_tool_result", "tool_use_id": "srvtoolu_xyz789", "content": [{"type": "web_search_result", "title": "Quantum Computing Breakthroughs in 2025", "url": "https://example.com"}]}}
```

Its `tool_use_id` repeats the `id` of an earlier `server_tool_use` block with `"name": "web_search"`, also opened by `content_block_start`. That block's query came through `content_block_delta` events, as `partial_json` within an `input_json_delta`. The cited response comes after the `web_search_tool_result` block.